**I heard the time-aware prompt was free on Humanity's Last Exam, with zero accuracy loss. Can I quote that?**

Only with a qualifier, because the two graders differed. Humanity's Last Exam (HLE) uses expert-written questions with exact answers. Anthropic added a sentence saying time matters and an elapsed-time clock to a single Claude Opus 5.5 agent at `medium` effort, and the typical question took 14% less time at 9% lower cost. With Claude Opus 5 as judge, the score showed no clear change: 0.9 points lower, with a 95% interval from 2.5 lower to 0.7 higher. A second grader, Claude Opus 4.6, scored the agent 1.9 points lower (95% interval 0.2 to 3.7 lower), and that interval excludes zero.